**Q: Maintaining a PHP app here, and I've been asked to add a Claude call that goes through our AWS account in us-east-1. Where does the region go, and what do I send?**

The region is a named constructor argument, `awsRegion`, on the PHP SDK's `Anthropic\Bedrock\MantleClient`. That class targets Claude in Amazon Bedrock, the Messages API on the `bedrock-mantle` endpoint. Install the packages with `composer require anthropic-ai/sdk aws/aws-sdk-php`, then send a model ID, `maxTokens` and a `messages` array:

```php
use Anthropic\Bedrock\MantleClient;

$client = new MantleClient(awsRegion: 'us-east-1');

$message = $client->messages->create(
    model: 'anthropic.claude-opus-5-5',
    maxTokens: 1024,
    messages: [
        ['role' => 'user', 'content' => 'Hello, Claude'],
    ],
);

echo array_find($message->content, fn ($block) => $block->type === 'text')->text;
```

This request uses Claude Opus 5.5. Its access criteria appear under Amazon Bedrock model access in the AWS console, so confirm that your account has it enabled.